An adviser at a small firm has been hired by a family that wants to sell its packaging business. Before any outreach begins, she needs a wide list of parties that might want to acquire it, and she wants two kinds on that list: strategic acquirers and financial acquirers.

The Investment Banking plugin in Anthropic's GitHub repository anthropics/financial-services has a command for this stage of the work. Its `/buyer-list` command is described as "Build a buyer universe for a sell-side process." A sell-side process is one run for the seller, and the buyer universe is the set of potential acquirers. The command covers both potential strategic and potential financial acquirers, so one request addresses both groups that she has in mind.

With the plugin installed, she names the sector:

```
/buyer-list packaging
```